ZDR, short for zero data retention, is available for streaming thinking summaries on Claude Platform: the feature is listed as eligible. Streaming thinking summaries means displaying a summary of Claude's thinking as it arrives and then the answer, using `display: "summarized"` in the `thinking` parameter. The eligibility comes with a caveat, which is that restrictions apply to Covered Models.